At a company that builds invoicing software, an agent session begins in the morning with the main repository attached. A teammate merges a rewrite of the tax module at noon. That afternoon, the agent still describes the old code when asked about it.

This follows from how self-hosted Claude Managed Agents treats repositories. A session can start with the repository cloned in its sandbox, but the self-hosted server doesn't refresh that clone. Commits made later on the Git host don't appear there automatically.

The fix is an instruction to the agent to fetch newer commits, for example: "Fetch the latest commits, then review the updated tax module." The developer gives the same instruction whenever the work depends on commits that arrived after the session's clone was made.